A group member returned by the Claude API can be recognized in two ways: by an address like `jane.doe@example.com`, or by a tagged ID like `user_01WxYzAbCdEfGhJkMnPqRsTu`. Both values are strings, and both sit on the member objects in the `data` array of `GET /v1/compliance/groups/{group_id}/members`, the List Compliance Group Members endpoint. The address is in the field `email`, and the user identifier is in `user_id`.